**Bare tool-name permission rules in Claude Code**

A bare tool-name rule is a Claude Code permission rule consisting of a tool name with no path, such as `Write` or `Glob`. Claude Code matches these rules at the tool level and doesn't warn about them, so leave them alone. They differ from path rules such as `Write(docs/**)`, which file permission checks never consult and which should be rewritten, in that example as `Edit(docs/**)`.